The usage dashboard for a podcast show-notes generator flags an oddity. Every call to Claude Haiku 4.5 sets a reasoning allowance of 3,000 tokens, yet some calls use far less and a few use more. The developer files it as a bug.

This is expected behavior for extended thinking, the deprecated Claude Platform setting that takes a thinking budget in `budget_tokens`. The budget is not enforced. Actual thinking can come in under the value or run past it.

The hard limit is `max_tokens`. A developer who needs a firm ceiling per request sets it there and points the dashboard alert at that number. Without interleaving (thinking between tool calls), `budget_tokens` has to remain below `max_tokens` and at 1,024 or more, or the Claude API returns a 400 error.